`claude-fable-5-2`, `claude-mythos-5-2`, `claude-opus-5-6`, `claude-sonnet-5-6` and `claude-haiku-5-5` are model IDs that Claude Managed Agents (beta) supports. Support also extends to several 4-series IDs: `claude-opus-4-8`, `claude-opus-4-7`, `claude-opus-4-6`, `claude-sonnet-4-6`, `claude-opus-4-5-20251101` and `claude-haiku-4-5-20251001`. The last two carry a date suffix as part of the ID. These eleven are a subset of the supported models, not the complete set.